A company with two Anthropic organizations and a single AWS account does not need a second account for its Claude safety data storage. It does need two buckets, each with a separate KMS key, because a bucket becomes tied to one organization through use. This is how customer-owned storage works in Enterprise Frontier Safeguards, which is in beta: the AWS account can be common, while buckets and keys are per organization.